# Briefing: what the Zoom plugin's Windows Video SDK skill offers and where it points

**Subject.** The `video-sdk/windows` skill belongs to the Zoom plugin, a partner-built Claude plugin kept in Anthropic's knowledge-work-plugins GitHub repository. Its topic is the Zoom Video SDK for Windows, which it describes as a C++ integration. The areas it says the SDK handles are video sessions, capture of raw audio and video, screen sharing, recording and real-time communication.

**Architectures.** Among the SDK's features, the skill counts multi-platform support, and it names x64, x86 and ARM64 as the supported targets.

**Material inside the plugin.** For .NET developers, the skill links to a guide on C++/CLI wrapper patterns, meaning ways to make a native C++ library usable from .NET. The skill calls it an 8-pattern guide that applies to any native library. The patterns listed by name are void*, gcroot<T^>, Finalizer, Strings, Arrays, Threading and LockBits, which is seven of the eight. The full guide sits in `examples/dotnet-winforms/README.md`.

**Material outside the plugin.** Two public Zoom resources are linked. The official documentation for the Windows Video SDK is at https://developers.zoom.us/docs/video-sdk/windows/, and the sample repository on GitHub is `zoom/videosdk-windows-rawdata-sample`, at https://github.com/zoom/videosdk-windows-rawdata-sample.

**Local samples.** The skill also records three local folders under `C:\tempsdk\`: `Zoom_VideoSDK_Windows_RawDataDemos\` for C++ demos, `videosdk-windows-dotnet-desktop-framework-quickstart\` for C# demos, and `sdksamples\zoom-video-sdk-windows-2.4.12\` for official SDK samples.